`<subdir>/CLAUDE.md` is a markdown instruction file placed inside a subdirectory of a project, and its scope is that subdirectory. It suits module-specific rules, such as when `frontend/` follows different conventions from `api/`. Claude Code does not load it at session start. Instead, it is loaded on demand, at the point when Claude reads files in that directory.